**My new Claude Skill isn't in the list. Now what?**

*Built a skill by chatting with Claude. It's not showing up anywhere. Fix?*

Add it manually. When you create a custom Skill (a package of instructions for your own workflow) through conversation, Claude generates a file that contains it. Download that file. Next, open Customize > Skills from Claude's left sidebar, click Add, choose Upload skill, and provide the file you downloaded. The usual route is to use Save skill on the generated file, and the upload is the fallback for when you don't see your skill. Custom Skills appear in the same list as Anthropic's built-in Skills.